Every few weeks, a climbing gym chain adds another agent or another permission to its class-scheduling tools. Dana, who maintains the login server, wants to know which parts of the work she does once and which parts come back.

Her agents run on self-hosted Claude Managed Agents, and Keycloak acts as the authorization server for the workload authorization grants that the deployment signs. The work has three layers. She sets up the realm once for each MCP server, here the scheduling server. Then she adds that server's scopes and the agents. Later, a new scope means repeating the scope steps, and a new agent means repeating the agent steps. Another MCP server or another deployment needs a realm of its own.

While she clicks through the screens, Dana leaves every Keycloak default alone unless a setup step tells her to change it.